*From an architect:* I read up on how Agent Skills are secured at the platform level and was satisfied. Does that clear the Skills our teams are submitting?

**Answer:** It settles one of two separate questions. Whether Skills are safe in general is a matter of platform-level security, and that is the part you've researched. Whether a particular Skill is safe has to be decided Skill by Skill.

For each submission, first evaluate it against the risk indicators: code execution, instruction manipulation, MCP server references, network access patterns, hardcoded credentials, filesystem access scope, and tool calls. Then complete the review checklist before deployment. The checklist applies equally to third-party Skills and to those from internal contributors, so your own teams' submissions go through it too.